**I'm a little nervous about letting an AI touch a design I've already finished. If I ask Claude to change something through the Canva plugin, I do get to see the result before it's saved, right?**

Right. According to the Canva plugin's listing in the Claude plugin marketplace, all edits pass through a preview-and-approve flow before they are committed, so that you stay in control. You see the proposed change first, and it is committed once you approve it. The plugin's edit skill, the one that modifies existing Canva designs, works through what the listing calls a "safe transaction-based protocol". A request like "Edit the headline text in my Canva design" goes through that preview step too.